A consultant works for two clients. One pays for Claude directly through Anthropic, and the other routes it through its cloud provider. He has just rebuilt both projects' Docker environments with Claude Code inside and wonders whether logging in works the same way in each.

The first move is identical. In the rebuilt dev container, the isolated environment where Claude Code runs, he opens a terminal, starts the CLI and follows the authentication prompt:

```bash
claude
```

What the prompt shows depends on the provider. With Anthropic, he signs in through a browser using a Claude account or an Anthropic Console account. With Amazon Bedrock, Google Cloud's Agent Platform or Microsoft Foundry, Claude Code uses his cloud provider credentials. Those should reach the container as environment variables or through workload identity, not as credential files mounted from the host.